Section 7, "Third-Party Work," of the k12-teacher-skills Individual Contributor License Agreement v2.2 sets out how a contributor may submit work that is not their original creation. Such work goes to Anthropic, PBC separately from any Contribution, the agreement's term for original work the contributor intentionally submits. The contributor identifies the complete details of the work's source and of any license or other restriction they are personally aware of, including but not limited to related patents, trademarks, and license agreements. The work must also be conspicuously marked "Submitted on behalf of a third-party: [named here]".